Setup of a channel through the Claude Tag API, a Claude Enterprise beta for managing Claude as a Slack teammate, has two effects: the channel gets an ID in the API, and its settings are stored. Claude isn't added to the channel in Slack as a result. The response's `id`, for example `slch_011CZkZmRt4vNq8sHbYw2KdX`, is worth saving, because later changes to Claude Tag settings are sent with it and not with Slack's channel ID.